**One renderable action per video segment**

To give a video model something definite to render, each segment of a multi-segment video gets a prompt with exactly one prescriptive line of action. That line states the story moment, or beat, that the segment delivers, in terms concrete enough for Seedance to put on screen (Seedance 2.0 is the version named in the QuickDesign CLI's README). Tying the movement to a time is helpful, as in the wording "around the third second she lowers her hand…". This is the action line rule of the QuickDesign skill's narrative-arc reference, found in anthropics/claude-plugins-community.